Some work given to Claude in Slack is reactive, meaning an event occurs and Claude responds to it. Other work runs on a schedule and belongs to Claude much as a recurring deliverable belongs to a teammate; Anthropic's Claude Tag guide for startups calls this routine reporting. The user states the desired outcome a single time, after which each run's result is posted where the team is already working. The feature the guide shows for this is Routines in Claude Tag.